Owen supports a marketing team's Windows laptops, and one analyst's Claude Code install fails in PowerShell with `Could not establish trust relationship for the SSL/TLS secure channel`. The office network sits behind a proxy that inspects TLS traffic, and Owen wants to know where the proxy's certificate has to go.

The Claude Code PowerShell installer downloads through .NET, and .NET validates TLS connections against the Windows certificate store. The proxy's CA (certificate authority) certificate therefore needs to be in that store before the installer runs. A user whose machine doesn't have it should ask the IT team to add it, which here means Owen. With the certificate in place, the analyst runs the installer:

```powershell
irm https://claude.ai/install.ps1 | iex
```

For Claude Code's own API requests after installation, the setting to use is the `NODE_EXTRA_CA_CERTS` environment variable.